A developer at an insurance-quoting company signed in to the team's self-hosted Claude Managed Agents server with `cma-server-admin login`, activated the resulting `cma-server` profile, and assumed every `ant` CLI command now reached that server. Later he found that a request had never arrived there.

The profile alone does not guarantee the destination. When the environment variable `ANTHROPIC_BASE_URL` is unset, `ant` can send a request to `api.anthropic.com` instead of the self-hosted server, even with the profile passed or activated. Whatever the request holds goes along with it: any key, secret, or other data. `ant beta:worker` commands are one example, since they ignore `--profile`.

The fix is to set the variable, in a terminal kept for this server, to the URL that `login` used, and to repeat the command in each new terminal:

```bash
export ANTHROPIC_BASE_URL=https://cma.example.com
```